**One apply to swap agents and repoint deployments?**

*Surely Terraform's ordering protects me here. If one change deletes the old Anthropic agent and points its deployments at the new one, the deployments are moved first, right?*

No. By default Terraform destroys the old agent first. Destroying or replacing an agent with the Anthropic Terraform provider permanently archives all of that agent's deployments, so they are archived even though the same apply points them at the new agent.

The plan won't alert you either, because it doesn't show the archiving of the deployments.

To keep them, split the work into two applies. Repoint the deployments in the first one while the old agent's block is still there, and remove that block only after the first apply succeeds.